A staff engineer named Ingrid opens the comparison report from her team's trial port and finds that every single row blames one of the porting rules. She is unsure whether her rules are terrible or the report is skewed.

Anthropic's Claude Code Migration Kit gives her reason to distrust the report. Its stress-test prompt, `prompts/03-stress-test.md`, compares a rule-following translation with a native one written without the rulebook, and states that the rulebook "is the defendant here, not the judge." The rules are on trial and do not settle differences in their own favor.

The prompt also insists that "native is wrong" must stay sayable. A difference that the rulebook wins indicts nothing. By the prompt's standard, a report where every difference indicts a rule is as suspicious as one with none, and Ingrid's report fits the first case.